Someone who needs to choose a starting point in a Griffin31 account, plan the fixes, carry them out in the Microsoft portals and keep track of the work can find a plugin for that purpose in the Claude marketplace. The tracking step uses Griffin31 cases. That plugin is named Griffin31, the same as the account it works on.